**"Unable to resize image," and it hints the file is damaged. Re-save or re-download?**

That depends on which of two Claude Code messages you see.

If it says the image's pixels could not be decoded (the file may be damaged, or use an encoding Claude Code cannot read) and the image is over the API limit, re-save it as a PNG or JPEG and try again.

If it says `the file is incomplete, damaged or 0 pixels wide or high`, first consider whether something is still writing the file. When it is still being written, read it again later. When it isn't, get a new copy of the image.